The `stakeholder-summary` skill, in the commercial-legal plugin of Anthropic's claude-for-legal repository, restricts what Claude may say about renewal tracking. A summary may not state "I've added it to the tracker," or an equivalent such as "it's in the tracker," "tracked" or "set a reminder," until Claude has verified that the `renewal-tracker` skill was run for that contract. Verification means looking in the outputs folder or the matter folder for a `renewal-tracker` output that names the counterparty or agreement.